**Q: My laptop has Node 18. Good enough for building an MCP App? Anything else I need first?**

No, upgrade first. Building an MCP App, an interactive UI application for the Model Context Protocol (MCP), requires Node.js 20 or higher, and version 18 falls below that minimum.

The other prerequisites concern background knowledge. Experience with the MCP TypeScript SDK helps you understand the server-side patterns that MCP Apps use, though it is helpful background and not a requirement. It is also recommended that you know MCP tools and MCP resources, because an MCP App combines both of those primitives.